A custom shell and a custom file editor, executed in each attempt's own sandbox, replaced the platform's built-in tools for every agent in a coding test that Anthropic ran between October 21 and 23, 2026. Delegation was kept narrow: a single predefined agent served as the subagent, with no inline agents and no dynamic workflows. Claude Haiku 5.5 filled that role under a Claude Opus 5.5 orchestrator, both at `medium` effort. The setup used the `multiagent_20261001` type of multiagent orchestration in Claude Managed Agents.